**Worked example: when does a chat get deleted on a Claude Enterprise plan?**

Suppose an organization on a Claude Enterprise plan has used the custom data retention controls to give chats a retention period of 30 days, which is the lowest value the controls accept. One standalone conversation receives its final message at 3PM UTC on March 1.

*Find the starting point.* Retention is based on the last observed activity, and for a chat that is the time of the last message. The count starts at 3PM UTC on March 1, whenever the conversation was first opened.

*Find the scheduled day.* With the 30-day period, the scheduled day is March 31.

*Find the time.* Deletion runs at midnight UTC on the scheduled day. This conversation is deleted at midnight UTC on March 31.

*List what is lost.* When chats reach the end of their retention period, they are deleted together with any artifacts within them. The same holds for chats that sit inside projects. The deletion is permanent: data past its retention period cannot be recovered.

*Variation: a later reply.* If someone sends another message in the conversation on March 20, that becomes the last message, and the 30 days are counted from it.

*Variation: a period in months.* Each month counts as 30 days, whatever its length on the calendar. Had the organization chosen three months, the calculation would use 90 days.